**`forceLoginOrgUUID` in Claude Duet for Mac**

`forceLoginOrgUUID` is a configuration profile key for Claude Duet for Mac, deployed in a profile for the preference domain `com.anthropic.aibo.macOS`. With the key in place, only users in the listed organizations can sign in. The limit applies the next time the app opens, and the value counts only when the profile enforces it. Admins use it when managing the app for an organization on a Team plan, or on an Enterprise plan in the private beta.